# Code review: client setup for Claude Models on Google Cloud (Anthropic managed)

A pull request adds this TypeScript module, built on `@anthropic-ai/google-cloud-sdk`. `myTokenSource` is the team's own object for minting Google access tokens.

```ts
import { AnthropicGoogleCloud } from '@anthropic-ai/google-cloud-sdk';
import { GoogleAuth } from 'google-auth-library';

const client = new AnthropicGoogleCloud({
  workspaceId: 'wrkspc_...',
  googleAuth: new GoogleAuth({ scopes: 'https://www.googleapis.com/auth/cloud-platform' }),
  bearerTokenProvider: async () => myTokenSource.getAccessToken(),
});
```

**Comment 1: two token sources.** The client resolves its Google bearer token by precedence: `bearerTokenProvider`, then `googleAuth` or `authClient`, then Application Default Credentials. In this module the token will come from `myTokenSource`, because the provider outranks the `GoogleAuth` object. If the token is meant to come from `GoogleAuth`, the provider has to go.

**Comment 2: call frequency.** A `bearerTokenProvider` runs on every request, not once at construction. Please confirm that `myTokenSource.getAccessToken()` is suitable for being called that often.

**Comment 3: no project.** The `project` option holds the GCP project id from which the base URL is derived, and it is absent here. If `ANTHROPIC_GOOGLE_CLOUD_PROJECT` is also unset and no `baseURL` is given, the client resolves the project lazily from the Google credentials, at or before the first request. That is valid, but a misconfiguration can then go unnoticed until that request.

**Suggested change.** Either pass `project: 'my-gcp-project'` explicitly or keep lazy resolution and add one line after construction, which makes the client fail fast on misconfiguration:

```ts
await client.ready;
```